A subagent's tool list can prevent a session from being created in Claude Managed Agents (beta). Take a coordinator that delegates to a research agent on its roster and lists a review agent in `workflows.predefined_agents` for its dynamic workflow runs. If either of those two agents has a custom tool named with the `ant__` prefix, the new session is refused with a 400, exactly as when the session's own agent has one. Already existing sessions are not stopped.